An identity engineer has just switched on a setting that Claude's link to Microsoft mail requires, and she knows it opens a sign-in method that phishers can exploit. Her plan is a narrow rule aimed at this one app.

That rule would not work. The Entra app for the Microsoft 365 connector for Claude Desktop in Claude for Government needs **Allow public client flows** set to **Yes**, which also permits the device-code sign-in flow. A Conditional Access policy scoped to the app registration cannot block that flow, because Conditional Access evaluates the resource a token is requested for rather than the client requesting it.

To block device-code sign-in, she scopes the Conditional Access policy to **All resources**. Doing so does not break the connector, which works whether or not the flow is blocked.